`computer_toolset_20260801` is the computer use toolset on Claude Platform. With Claude Fable 5.2, it is what a request declares for computer use on any platform other than Amazon Bedrock. It takes the place of the earlier `computer_20251124` tool, for which Claude Fable 5.2 returns a 400 error on those platforms. Code migrating from Claude Fable 5.1 that still uses the earlier tool should move to the toolset.